`Drawing` and `Aspect` are header lines in the floor layout contract of Anthropic's claude-for-manufacturing plugin. `Drawing` is provenance only: file name, sha256 (first 12 characters), date received, machines read, unlabeled shapes, and legend used yes or no. `Aspect` is the drawing's width divided by its height, and the schematic keeps that ratio at any width. The contract's Fairview example shows both:

```
- **Drawing:** fairview-floor-plan.png, sha256 18c963f688f7, received 2026-11-10, 7 machines read, 1 unlabeled shape, legend used no
- **Aspect:** 1.60
```